A technical writer runs a Python script that asks Claude Haiku 4.5 for long training manuals, and the text keeps breaking off mid-paragraph. She wants the model to carry on from the exact spot where it stopped.

The Claude Cookbook notebook "Sampling responses from Claude beyond the max tokens limit", published May 8, 2024, demonstrates this. The `max_tokens` parameter caps one response. To get past the cap, the notebook sends another request whose final message is an assistant message holding the content of the cut-off reply. This is called a prefill, and Claude continues from it.

The technique is accepted only on the legacy model Claude Haiku 4.5 (`claude-haiku-4-5`), which is why the notebook uses that model. On Claude Opus 5.5, Claude Sonnet 5.5, Claude Fable 5.1 and Claude Haiku 5.5, such a request returns a 400 error.